**File upload URL, uploaded files and file deletion**

Three tool names on one Claude marketplace listing refer to files. A file upload URL appears in `generate_aws_marketplace_file_upload_url`, uploaded files appear in `get_aws_marketplace_uploaded_files`, and deletion of an uploaded file appears in `delete_aws_marketplace_uploaded_file`. This trio makes up the file tools of the AWS Marketplace plugin for Claude, which the listing describes as a way to discover, evaluate and procure cloud solutions.